An archived workspace may still be listed on a telemetry destination, and its archived state is no obstacle to clearing that entry. Send the destination's `tdst_...` ID and the archived workspace's ID in a `DELETE` request, and the entry comes off the destination's workspace list. The Claude API offers this through its beta endpoint named Remove a Telemetry Destination Workspace.